**Clicks landing on the wrong surface at a car dealership**

A parts-desk agent checks a supplier's website and then enters orders in the dealership's desktop inventory program. The developer routes calls by tool name alone, and a keypress meant for the web page reaches the desktop program.

The Claude API lets the computer use toolset (`computer_toolset_20260801`, for desktop control) and the browser use tool (for tasks that stay inside webpages) be declared in one request. They work independently, each in its own coordinate frame, and some member tools share a name, such as `screenshot` or `key`. The `toolset_name` value tells those calls apart. This block is a desktop action:

```json
{
  "type": "tool_use",
  "id": "toolu_01Sb4g7TkY9wLu3pX6zM8eQc",
  "name": "key",
  "toolset_name": "computer",
  "input": { "text": "Tab", "repeat": 4 }
}
```

The router should dispatch on the pair of `toolset_name` and `name`.